**Sending a reply to the background while it is still being written**

A data analyst named Wen often asks Claude Code for long explanations of her team's reporting scripts. She had once moved a session to the background partway through an answer and lost that answer, so she got into the habit of sitting through every response before stepping away.

That habit came from older behavior of the `/bg` command. Claude Code 2.1.153 (May 28, 2026) changed `/bg` so that running it while Claude is responding continued the response in the background session instead of dropping it. On that release, Wen could type `/bg` in the middle of a reply and the reply carried on there. She can confirm her installed version with `claude --version`.